Calculating Zoom usage minutes for billing draws on three capabilities: the Reports API, real-time tracking and the Session Quality API. In the Zoom plugin for Claude (anthropics/knowledge-work-plugins), the minutes-calculation guide assigns one skill to each. Work with the Session Quality API belongs to `zoom-video-sdk`, real-time tracking belongs to `webhooks`, and the Reports API belongs to `zoom-rest-api`.